The head of data at an insurance company has a practical objection to a proposed AI agent. The firm's most useful material is its own: large stores of in-house data, spreadsheet-based models and research notes written by staff. An agent that sees only outside market feeds would miss all of it.

Anthropic's Financial Analysis Solution (FAS), which financial institutions can use as a foundation for building AI agents, addresses this through its enterprise analytics integrations. FAS has native connections to Databricks, Snowflake and Box. These give agents access to proprietary data lakes, financial models and internal research. If the insurer keeps its material on those three platforms, an agent built on FAS can reach it through the native connections, alongside the solution's separate integrations for market intelligence and for deal and company data.